**Q: Caching passed review last quarter and we've only reordered a few prompt pieces since. Is it safe to assume our Claude API agent still hits the prompt cache?**

No. Any change to how the prompt is assembled calls for a fresh check, and reading the code can't serve as that check. The evidence is in the usage fields of the responses. Let the loop warm up, then compare three numbers:

- `cache_read_input_tokens`, the input served from the cache, should dwarf regular `input_tokens`.
- `cache_creation_input_tokens`, the input newly written to the cache, should be about the size of one turn.

If the write figure looks like the whole conversation on each request, the prefix is being rewritten instead of reused, and your reordering is a likely suspect. Repeat the comparison after every prompt-assembly change, however small.